Anthropic's Linked Identity Terms, at anthropic.com/legal/linked-identity-terms, say how a developer may use the Claude name and logo in connection with the Claude sign-in button. The Linked billing button has its own counterpart, the Linked Billing Beta Terms, at anthropic.com/legal/linked-billing-terms. Both buttons are part of Claude Platform OAuth, which is in beta. They look alike, yet the rules for the name and logo are found in a different set of terms for each one.